**Q: We're scoping a new annotation feature for our Zoom React Native Video SDK app. I recall the annotation helper being flagged as deprecated in the reference. Is that correct?**

That matches what the partner-built Zoom plugin for Claude reports. Its React Native Video SDK troubleshooting notes, kept in the anthropics/knowledge-work-plugins repository, say that the crawled reference marks deprecation signals on the annotation helper's type and class pages. The notes recommend treating annotation helper APIs as version-sensitive. Before adopting those APIs for a new feature like yours, the recommended step is to verify that they are currently supported.